**Q: I've maintained projects with tiered enforcement before. My understanding is that anthropics/claude-code-playground uses four tiers ending in a permanent ban. Is that correct?**

Correct. The Code of Conduct of anthropics/claude-code-playground calls them Community Impact Guidelines, and community leaders follow them when determining the consequences for any action they deem a violation. The four numbered levels are:

1. Correction
2. Warning
3. Temporary Ban
4. Permanent Ban

Each level has two parts: a "Community Impact", which describes the kind of behavior the level covers, and a "Consequence", which describes the response to it.